**We ship weekly and never touch stored messages. Why did our last deploy break preserved thinking in Claude chats that were already open?**

Check whether the release changed `system` or `tools`. With preserved thinking on the Claude API, each `thinking` block's signature records the conversation, and when the block is replayed a prefix check confirms that what came before it is unchanged. New wording in the system prompt or a revised tool definition is an edit for every conversation in progress, even when the messages are identical.

The cleanup release carries the same risk. Code that makes your harness append-only, so that it adds to history and never rewrites it, can itself alter the `system` or `tools` those conversations receive. Review that release as you would any other prompt or tool change.